**Design note: a log-analysis team on Claude Managed Agents**

*Approach.* We adopt the orchestrator pattern from the Claude Cookbook notebook published July 2, 2026, on the `managed-agents-2026-04-01` beta. In its original web-research form, a frontier model plans and synthesizes without ever reading a raw page, and cheap workers read in parallel context windows and return condensed findings. The economics carry over to any workload whose token-heavy leg a cheap model can do. Log analysis is one such workload, along with document review and codebase sweeps.

*Context isolation.* A worker instance handles a single focused sub-question inside its own session thread. In the web-research case, this keeps giant pages out of every other agent's context, and we want the same property for bulky logs.

*Delegation plumbing.* We define no coordination tools. Adding a `multiagent` block to the orchestrator is enough for the server to grant it `create_agent`, `send_to_agent` and `list_agents`, and to grant workers `send_to_parent`. The orchestrator gets no tools of its own.

*Known risk: prompt drift.* The orchestrator cannot read the system prompts of its workers. When it calls `create_agent`, it passes an agent name and a task string, relying on whatever its own system prompt says about how workers behave. Nothing on the server keeps that account consistent with the actual worker prompts, so we will review the prompts together whenever one changes. If we add a second worker type, the orchestrator's prompt must name each type explicitly.